**Dividing the work among threads: a Python chat client for Claude Managed Agents async tools**

A support-desk chat client talks to a Claude Managed Agents session created with `async_tools={"type": "enabled"}`, so the agent can reply to the user while tool calls run. A practical layout gives each job its own thread.

**Stream reader.** It reads events and dispatches them, and it never does slow work or waits for the keyboard. Anything that blocks it delays every later event.

**Input reader.** It lives outside the stream loop. Whenever the user submits a message, it calls `client.beta.sessions.events.send` at once. Open tool calls are no reason to queue the message.

**Tool workers.** Slow custom tools, the tools that your code runs, execute in the background. Calls can run at the same time, so whatever they share needs a guard:

```python
import threading

notes_lock = threading.Lock()
ticket_notes: list[str] = []

def add_note(text: str) -> str:
    with notes_lock:
        ticket_notes.append(text)
        return f"{len(ticket_notes)} notes on the ticket"
```

**Approval worker.** When a call arrives with `evaluated_permission` set to `ask`, this thread gets a decision and sends a `user.tool_confirmation` event whose `result` is `"allow"` or `"deny"`. It does not launch the tool. For a custom tool such as `issue_credit`, the client keeps the allowed call aside and passes it to a tool worker only when the server echoes the confirmation.

With this split, a user can type "also check my last order" while `issue_credit` awaits approval and a slow lookup is still running. The message goes out immediately, and the stream reader stays free to receive the next event.